`/seo-audit`, a search engine optimization skill in Anthropic's marketing plugin, gives five things for each content gap it identifies. They are the topic or keyword to target, why it matters (search demand, competitor coverage, funnel stage), a recommended format such as a blog post, landing page, guide or comparison page, a priority of high, medium or low, and an estimated effort: quick win (1-2 hours), moderate (half day) or substantial (multi-day).